**`administratorPolicy` in sec-default**

With several managed sources of policy in Claude Code, the sec-default mod holds what `administratorPolicy` holds as well. It takes an option such as `allowModsToOverrideDenyRules`, which lets a person's plugins override deny rules, only where `administratorPolicy` says so too. A Cowork cloud session is treated separately: it sets the option aside in the settings that its organization serves.